**Code review checklist for an OAuth refresh function (Linked billing)**

*A teammate wrote our Python token refresher for Claude Platform Linked billing. What details should I check?*

Linked billing, part of the Claude Platform OAuth beta, gives each customer their own tokens. Check three things in the refresh. The request has no `scope` parameter. The client assertion, the JWT that authenticates your app, is read from its file on every refresh, not once at startup. Both expiry times count from when the refresh was sent:

```python
request = {
    "grant_type": "refresh_token",
    "refresh_token": refresh_token,
    "client_id": CLIENT_ID,
    "client_assertion_type": "urn:ietf:params:oauth:client-assertion-type:jwt-bearer",
    "client_assertion": Path(os.environ["CLIENT_ASSERTION_FILE"]).read_text().strip(),
}
issued_at = int(time.time())
response = httpx2.post("https://auth.claude.com/v1/oauth/token", json=request)
body = response.json()
expires_at = issued_at + body["expires_in"]
refresh_expires_at = issued_at + body["refresh_token_expires_in"]
```

Error handling is left out here. A timestamp taken after the response arrives is a bug worth flagging.